**Which tools and cost features were on the agenda for the November 2026 Claude on Google Cloud webinar?**

The listed topics for "Build Agents with the Claude Platform on Google Cloud," scheduled by Anthropic and Google Cloud for November 17, 2026, named four features for building an agent: code execution, the Files API, Agent Skills and the Advisor tool. For managing cost and performance, the agenda named two more: prompt caching and batch processing. A further topic covered getting started with existing Google Cloud IAM credentials, with usage billed on the Google Cloud invoice and drawn down from the customer's commitment. The offering presented on the webinar's page is Claude Models on Google Cloud (Anthropic managed).